Anthropic's model comparison of November 12, 2026 listed prices per million tokens, input then output, for usage billed by the token. Claude Haiku 5.5 was priced at $0.10 / $0.50 for prompts up to 100k tokens, and at $0.50 / $2.50 for longer prompts. Claude Sonnet 5.5 was listed at $2 / $10, Claude Opus 5.5 at $4 / $20, and Claude Fable 5.2 at $8 / $40.